# Worked example: a conversation that outlives its container

This sequence follows one session, `demo-1`, through the hybrid mode of the Tier 1 Local Docker research agent in Anthropic's claude-cookbooks repository. Hybrid mode runs the Claude Agent SDK research agent behind a server and persists its conversations.

**1. Start the server.** Docker Compose is run from `claude_agent_sdk/hosting/docker/`. It brings up the FastAPI server with `./sessions` mounted at `/data`.

```bash
cd claude_agent_sdk/hosting/docker/
docker compose up --build
```

**2. Send the first message.** From another shell, post a JSON body with a `prompt` field to port 8000. The session ID, which identifies the conversation, is part of the URL path.

```bash
curl -N -X POST http://localhost:8000/sessions/demo-1/messages \
  -H 'Content-Type: application/json' \
  -d '{"prompt":"What are the latest AI agent trends?"}'
```

**3. Follow up.** The next prompt refers to "the second one," which only makes sense given the first turn. Since it goes to the same session ID, the agent remembers that turn.

```bash
curl -N -X POST http://localhost:8000/sessions/demo-1/messages \
  -H 'Content-Type: application/json' \
  -d '{"prompt":"Tell me more about the second one."}'
```

**4. Check the server.** The health endpoint is on the same port.

```bash
curl http://localhost:8000/health
```

**5. Restart and continue.** Stop the container, run `docker compose up` again, and send another follow-up to `demo-1`. The agent still has the context of the conversation, because the host folder `./sessions` preserved the container's `/data` directory across the restart.